**`isTextDisplayOnly` in Claude Code mods**

`isTextDisplayOnly: true` makes a Claude Code mod's slash command print its text without Claude reading it. The `command.run` hook returns it alongside `text`. Three conditions apply: the hook doesn't call `next`, the command's `$.command.register` call leaves `immediate` off, and Claude Code is v2.1.326 or later. If any of these fails, Claude can read the text. A JavaScript example:

```javascript
on('command.run', { command: 'standup' }, async ($, e) => {
  const text = 'Summary for the last ' + (e.args || '1') + ' day(s): ...'
  return { text, isTextDisplayOnly: true }
})
```